**Is `*File` a safe shortcut for Files API permissions?**

*I've written plenty of IAM. On Claude Platform on AWS, `aws-external-anthropic:*File` should cover exactly the Files API, right?*

No, that wildcard both misses an action and catches unrelated ones. It matches `CreateFile`, `GetFile`, and `DeleteFile`, but it skips `ListFiles`, whose name ends in "files". IAM also compares action names case-insensitively, and "Profile" ends in "file". As a result the pattern matches `CreateUserProfile`, `GetUserProfile`, `UpdateUserProfile`, and `DeleteUserProfile` too.

Whether you are granting or denying, spell out the four Files API actions:

```text
aws-external-anthropic:CreateFile
aws-external-anthropic:GetFile
aws-external-anthropic:ListFiles
aws-external-anthropic:DeleteFile
```

That list includes file listing and leaves the user profile actions untouched.